A backend engineer maintains a nightly job that archives recorded calls for a training team. The job usually succeeds, yet on some nights the downloads are rejected, and she wants to make the code sturdier.

The phone reference in the Zoom plugin, a partner-built Claude plugin in the anthropics/knowledge-work-plugins repository, has two pieces of advice about how code that downloads Zoom Phone recordings should be built. One is to handle redirects while preserving auth headers where they are needed. The other is to keep a fallback retry path for temporary scope or permission regressions. Both belong to its answer pattern for a `download_url` that returns 401 or 403, alongside generating a fresh token from the app that owns the needed scopes. The engineer can review how her job treats auth headers across redirects and then add the retry path.